Before setting the `model` value for a ticket routing integration on the Claude API, a developer has three things to weigh: how much the classification costs, how often the label is right, and how long the answer takes to come back. The choice of Claude model rests on the trade-offs among them, that is, among cost, accuracy and response time. For ticket routing the candidates are Claude Haiku 5.5 for simple, high-volume labeling and the larger Sonnet model for harder problems.